Ingrid has built a custom role for the editors at her news organization and is searching a new hire's entry for a place to attach it. She can't find one.

On Claude Enterprise plans, a custom role (a set of permissions for features, connectors, models, and admin areas) is assigned to groups and never directly to an individual member. The new hire receives the role by belonging to a group that has it.

Ingrid has two ways to make the assignment. She can go to Organization settings > Roles, click the role, select one or more groups in the groups selector, and click "Save role." She can also assign the custom role while creating or editing a group in Organization settings > Groups.

The new hire's member role must also be "Custom," since custom roles don't affect members with the User, Admin, or Owner role.